Where a session launch script lives decides how to attach it to a Claude Code self-hosted runner, the process that runs cloud sessions on your own infrastructure (public beta, Team and Enterprise plans). A platform engineer who wants every customization together in a single hooks directory writes the script as the `command` hook. An engineer whose wrapper sits outside that directory points `--exec-path` at it. The two don't combine: a `command` hook never runs on a runner that was also given `--exec-path`, since the flag wins.